**Memory aid: one path, seven spellings**

Every Anthropic SDK reaches the Rate Limits API by one of two routes. The short route runs from the client to the organization to rate limits and concerns organization-level limits. The long route inserts "workspaces" in the middle and concerns the limits of a workspace. The API behind them mirrors the Rate limits page in the Claude Console: it reads limits at both levels, and it can set and clear a workspace's limits so that provisioning code does the work instead of a person in the Console. The languages differ in spelling, and they sort into families.

*Properties, lowercase first letter.*
- Python, with underscores: `client.organization.rate_limits` and `client.organization.workspaces.rate_limits`
- TypeScript, camel case: `client.organization.rateLimits` and `client.organization.workspaces.rateLimits`
- PHP, camel case with arrows: `$client->organization->rateLimits` and `$client->organization->workspaces->rateLimits`

*Capitalized names.* C# and Go share one spelling: `client.Organization.RateLimits` and `client.Organization.Workspaces.RateLimits`.

*Method calls at every step.*
- Java, camel case: `client.organization().rateLimits()` and `client.organization().workspaces().rateLimits()`
- Rust, with underscores: `client.organization().rate_limits()` and `client.organization().workspaces().rate_limits()`

Two cross-links help recall. Rust is Python's spelling with parentheses added, and Java is TypeScript's spelling with parentheses added.

Whatever the language, requests to `https://api.anthropic.com` need Admin API credentials. Teams on Claude Models on Google Cloud (Anthropic managed) can call the endpoints that read limits, and they substitute that platform's base URL and credentials for the Anthropic address and the Admin API key.